**Credential types that the self-hosted Agent Proxy doesn't support**

The self-hosted Agent Proxy (public beta, requires Claude Tag) adds a saved credential to each allowed request from a Claude Code session in a self-hosted environment, if one is set up for the request's host. Two kinds of Claude Tag access are excluded: Claude can't use federated connections or **Body parameter** credentials through the proxy. Check your bundles, the named sets of access created in Claude Tag, for these two types before you move sessions behind the proxy.